The Roam Research connector, which lets Claude work in graphs from the note-taking tool Roam Research, is set up in three steps. First, the user adds the connector, which is listed in the Claude marketplace on claude.com. Next, the user signs in to Roam. Last, the user picks the graph or graphs that Claude should use.